The MyChatBot connector for Claude covers the day-to-day running of a business's AI sales agent. A user can ask Claude how the shop did this week and receive orders, revenue and the channels they came from. From the same chat, the user can read any customer conversation, see the newest leads and check what the agent has learned.